**Q: I tried AI on my research a while back and found its limits. Why revisit it?**

AI capabilities are advancing rapidly, so an older impression may no longer hold. The Claude Academy course AI Fluency for Scientists (beta) has a part called "Find the edge of Claude's evolving capabilities", which teaches that being truly AI literate requires three things: staying adaptive, keeping an experimental mindset, and learning to think bigger about what is possible. After working through it, you have a first-hand sense of how far AI can go today, and a more ambitious version of one of your own ideas.